Priya, a cost estimator at a construction firm, keeps her bid spreadsheets on the office file server at `\\server\share`. She uses Claude Desktop on third-party (3P) on a Windows laptop and wants the agent to work on those spreadsheets where they are, instead of copying them to her desktop each morning.

She can attach the share as a workspace folder, which is a folder attached to a session so that the agent can read, create and modify the files inside it. Raw UNC paths such as `\\server\share` are not supported, so she first maps the share to a drive letter, for example `Z:\`. She then selects that mapped drive in the folder picker. For tasks, she should avoid any network folder that Windows keeps available offline through Offline Files, because a shell command there can delete files.